**`case` validation of an enumerated setting**

The plugin-settings parsing guide in the plugin-dev toolkit for Claude Code validates a field with a fixed set of values by using a bash `case` statement. In its example the field is `mode`, read from `$FRONTMATTER` (the extracted YAML block of the settings file), and the allowed values are `strict|standard|lenient`. The `*)` branch reports anything else on stderr and exits with status 1.

```bash
MODE=$(echo "$FRONTMATTER" | grep '^mode:' | sed 's/mode: *//')

case "$MODE" in
  strict|standard|lenient)
    # Valid mode
    ;;
  *)
    echo "Invalid mode: $MODE (must be strict, standard, or lenient)" >&2
    exit 1
    ;;
esac
```